**How to set up a Zoom Virtual Agent WebView on Android, following the Zoom plugin's skill**

These steps follow `virtual-agent/android`, a skill in the partner-built Zoom plugin for Claude, published in Anthropic's knowledge-work-plugins GitHub repository. They cover hosting, configuration, the bridge between page and app, and link handling.

1. **Host the campaign.** Load the Zoom Virtual Agent campaign URL in an Android WebView, the view that renders web content within the app.

2. **Supply runtime context.** Inject it through `window.zoomCampaignSdkConfig`, which is the name the skill gives for this purpose.

3. **Register the JavaScript bridge.** The bridge carries callbacks from the page's JavaScript to native Java or Kotlin code. Register it for `exitHandler`, `commonHandler` and `support_handoff`.

4. **Check the order of initialization.** The skill lists this among its hard guardrails: handlers have to be initialized before the app expects any JS callbacks.

5. **Choose how links open.** The skill prefers DOM links or `window.open` handling, combined with explicit native routing.

6. **Keep `openURL` in a limited role.** The skill calls `openURL` command handling legacy, and a hard guardrail says to treat it as a compatibility path only.

Two of the skill's quick links relate directly to these steps. Bridge examples are linked at `examples/js-bridge-patterns.md`, and the WebView lifecycle page is at `concepts/webview-lifecycle.md`. When something fails, the skill also links `troubleshooting/common-issues.md`.